Two dated constants can turn up when reviewing Go code that lets Claude call tools on a remote MCP server through the beta MCP connector. The date suffix tells them apart. The older one ends in `2025_04_04` and is deprecated, so it should be replaced. The one to keep ends in `2025_11_20`, and its full typed name in the Claude Go SDK is:

```go
anthropic.AnthropicBetaMCPClient2025_11_20
```